**Self-test: system tasks and sessions in the Claude bash tool**

Background: the bash tool (`bash_20250124`) on the Claude Messages API lets Claude request a shell command in a `tool_use` block. The developer's application runs it and replies with a `tool_result` block.

**1. Claude requests `export PATH=$PATH:/new/path && echo $PATH`. On the following turn the new directory is missing from `PATH`. Where is the fault most likely to be?**
In the application. Bash session state is held client-side, and the application must maintain the shell session from turn to turn. One bash process kept alive across calls preserves environment variables and the working directory, whereas a fresh process per call discards them.

**2. Name a command for checking resources and one for managing processes.**
`df -h && free -m` checks disk and memory. `ps aux | grep python` lists the Python processes. Along with environment setup, as in question 1, these are the common system tasks for the tool.

**3. A configuration script needs one line changed and then has to be run. Can `vim` do the edit?**
No. The session cannot run `vim`, `less`, a password prompt or anything else that waits for stdin. The text editor tool complements bash here: Claude edits the script with it and then requests the command that runs the script through bash.

**4. Could Claude open a graphical system monitor in place of `free -m`?**
It cannot, because the session is command-line only and GUI applications do not run in it.

**5. A requested command fails with `Permission denied`. What goes back to Claude?**
The error message as the `tool_result` content, with `is_error` set to `true` to mark the call as failed.